The brand team at a cosmetics company keeps asking what Claude has been told to do in their Slack workspace, and a developer has been pasting the text by hand into a wiki page. A script could fetch it instead.

The Claude Tag API, a beta limited to Claude Enterprise organizations, offers Get Slack Workspace for this. It takes the workspace's API ID, which starts with `slws_`, not Slack's own workspace ID. Find it by filtering List Slack Workspaces with `slack_workspace_id`; one returned item means that the workspace is set up. Then, in the Python SDK:

```python
client = anthropic.Anthropic()

workspace = client.beta.organization.claude_tag.slack_workspaces.retrieve(
    "slws_011CZkZnWa7xPc3uJfZe5LgT"
)

print(workspace.settings.instructions)
```

The returned workspace object carries its IDs, its settings and their sources, and when it was set up and last changed. The instructions are at `settings.instructions`.